A car-buying concierge splits each request among several agents: one compares dealer prices, another gathers insurance quotes, a third looks at financing. Midway through a session the customer mentions that he will pay cash. The developer wants to see which agents are at work, watch the price comparison live and stop the financing research alone.

Session threads in Claude Managed Agents give that control. In a multiagent session, where the session's agent hands work to other agents, each agent works in a thread. Threads support four operations: list, stream, interrupt and archive.

Listing the threads shows the developer the agents' lines of work in the session. Streaming the dealer-price thread follows its progress. Interrupting the financing thread halts research that the customer has made pointless, and the developer can then archive that thread.